An estimate of about 750k words per million tokens overstates capacity by nearly 200k words if it is carried over from older Claude models to the current tokenizer. The approximate figure there is 555k words, or 2.5M Unicode characters, for 1M tokens. The larger number holds only for models that came before the change. That change is the tokenizer introduced with Claude Opus 4.7.